A support-tool developer overlays arrows on customers' 1920×1080 screenshots, using button positions from a standard-resolution-tier Claude model. He assumed the long side shrinks to 1,568 px and converted coordinates as though the image were 1568×882. Every arrow misses its button by a visible margin.

Claude has two resizing limits: a maximum edge length and a visual token budget, where cost is `⌈width / 28⌉ × ⌈height / 28⌉`. For nearly all photos and screenshots, the token budget sets the final size. The edge limit governs only elongated images, such as panoramas or tall phone screenshots.

On the standard tier (1,568 px, 1,568 tokens), his screenshot actually becomes 1456×819. The fix is to stop scaling to the edge by hand and compute the largest aspect-preserving size that meets both limits. He can then upload at 1456×819, or rescale the returned coordinates from those dimensions.